Claude Tag can locate the current version of a document that is recreated regularly. For a pricing deck that is remade every quarter, post this in Slack:

```text
@Claude find the latest pricing deck and post where it lives.
```

Claude replies in the thread. Searching Google Drive, Notion or Confluence for the deck depends on the channel having a "Knowledge and docs" connection.